**`read_only`, `readOnly`, `ReadOnly`: one Boolean on Claude Tag domain entries**

`read_only` is spelled `readOnly` in the Java and PHP SDKs and `ReadOnly` in C# and Go. Under any spelling, it's the Boolean that says a Bundle's domain entry (an allow or block rule) can't be updated or deleted through the Claude Tag API. It has no connection to Claude Tag read-only mode. It also has none to the **Read-only** label in claude.ai, which describes the methods that an entry allows. The API is a beta available to Claude Enterprise organizations only.